**`encrypted`, `legacy_binary`, and `too_large` in Inference hooks**

`encrypted`, `legacy_binary`, and `too_large` are `reason` values that accompany `sensitivity_labels.type` `unreadable` in a file frame, the upload request that Inference hooks send to a Claude Enterprise AI security server (file checks are in beta). `encrypted` means the file is encrypted or rights-protected, though not every such file gives this reason. `legacy_binary` means an older binary Office file from which no Microsoft Purview label could be read; an old file with a readable label gives `found`. `too_large` means the label data, or the structure holding it, takes more than the read allows. It is unrelated to the organization's file size limit.